Nadia organizes weddings and uses a Cowork session on her laptop, in the Claude Desktop app, with approvals skipped. Claude Code refuses to read a seating chart for an artifact because the file is outside the session's connected folders. Her first idea is to drop a symlink to the chart into a connected folder.

That workaround won't help, because a path through a symbolic link is also one that Claude Code can't confirm as a regular file in those folders. Most of the time this refusal needs no response from her, as its text already directs Claude to use a plain file inside the connected folders. The couple approved this specific chart, though, so Nadia wants it and no substitute. She copies it into one of the connected folders as a regular file, not a symlink, and repeats her request.